**I read that Cox Communications uses Claude in its Cube project. Does that mean Claude took over from their old churn models?**

No. The Cube is Cox's six-layer set of data and AI-generated inferences about customer behavior, and Eric Pace, Cox's Head of AI, said in a June 25, 2026 Q&A with Anthropic that what Claude adds is the layer on top of classic machine learning. A classic machine-learning model gives the churn prediction. The added layer extends that prediction, makes it situational and context-aware, and then lays out all the situations in which Cox needs to treat that churn. Pace's reason for the extra layer was that "churn isn't treated equally in every scenario."